`updateTasks` runs tool-call steps side by side in the Claude Managed Agents (beta) TypeScript reference loop. Each step is keyed by step name plus call ID and gets its own `AbortController`. A task whose key is no longer among the needed steps is aborted, for example an approval prompt that another client already answered. The developer's `callTool` and `approvedByUser` functions receive the `AbortSignal` and should stop when it aborts.

```typescript
if (step) steps.set(`${step.name} ${call.id}`, (signal) => step(call, signal));
// ...
for (const [key, task] of tasks) {
  if (!steps.has(key)) task.abort();
}
```